Giving non-paying users a high-quality experience without harming financial sustainability was the aim for the free tier of Perplexity's answer engine, as Anthropic's customer story told it. The model Perplexity chose for that tier was one Anthropic called the fastest and most cost-effective for its intelligence category: Claude 3 Haiku. Paid users were instead offered Claude 3 Opus or Claude 3.5 Sonnet.